**Decision guide: BigQuery connection or Google Cloud identity in Claude Tag**

An admin who wants Claude Tag to reach Google Cloud data has two routes to compare.

| | BigQuery connection | Google Cloud identity connection |
| :- | :- | :- |
| Credential | A stored key | A short-lived identity token exchanged at your workload identity pool; no service account key is stored in Claude |
| Reach | One Google service, BigQuery | The Google API hosts under the connection's **Allowed hosts**, within its IAM roles |

**Choose the BigQuery connection** when BigQuery is the only Google service Claude needs and a stored key is acceptable. It won't extend to another service such as Cloud Storage.

**Choose a Google Cloud identity** when Claude needs other Google APIs or when you prefer not to store a key. Two follow-up questions shape the setup.

*Is the resource's project inside a VPC Service Controls perimeter that restricts the API?* If so, the perimeter needs an ingress rule for that API. The rule lets the identity call the API in the project, while IAM roles go on deciding what it can read or change. You can allow less by limiting the rule to specific methods, where Google supports that. Because the rule admits the identity from any network, the perimeter offers no barrier to someone holding stolen credentials.

*Does the target bundle already hold a Google Cloud connection?* A bundle is the group of connections that you add the identity to. If an existing Google Cloud connection there lists the same host under **Allowed hosts**, Claude would never use the new connection for that host, and the dialog reports that a connection "already covers" the host "in this bundle". Remove the shared host or pick a different bundle.